**Why the first Windows start of Claude Science is slow**

A download of roughly 150 MB from `downloads.claude.ai`, together with sandbox setup, explains the long first start of the Claude Science desktop app on Windows. The download is the app window engine, and no window shows until these steps finish. An open window does not mean setup is over, since the starter environments for Python and R need several more minutes in the background. The Start menu and the desktop are the places to launch it. Access to this now-closed app stopped December 16, 2026, or January 8, 2027 for Enterprise.